A network administrator at a shipping firm is trimming background traffic on a slow branch-office link. She would like Claude Desktop to drop its usage statistics and other optional calls to Anthropic.

Claude Desktop on 3P (third-party deployments) offers `disableNonessentialTelemetry`, shown as "Block nonessential telemetry". This boolean defaults to `false` and dates from version 1.2581.0. Setting it to `true` blocks product-usage analytics, which come from both the app and Claude Code and contain no message content. It also stops other nonessential requests to Anthropic.

Two side effects concern the firm's developers: Claude Code's error reports stop, and so do its plugin auto-updates unless Claude Code's settings allow them. The key applies only while the app runs in third-party mode.